The founder of a small coaching startup has to explain to her co-founder why their React app should add a second Zoom package on top of the core video library.

The Zoom plugin's React hooks reference, in anthropics/knowledge-work-plugins, lists five key benefits of `@zoom/videosdk-react`. Simplified State means automatic participant state management. Reference Stability means that the hooks maintain stable references. TypeScript Support means that full type definitions are included. Flexible means it can be used alongside the core SDK, `@zoom/videosdk`. Customizable means that its components accept standard React props.

The last point is visible in how the video container takes an ordinary `style` prop:

```tsx
const participants = useSessionUsers();

<VideoPlayerContainerComponent style={{ width: '100%', height: '400px' }}>
  {participants.map(participant => (
    <VideoPlayerComponent key={participant.userId} user={participant} />
  ))}
</VideoPlayerContainerComponent>
```

These five benefits are the reference's own claims, and the founder can present them that way. The package requires React 18+ and a Zoom Video SDK account with credentials.